**Q: I've got my Claude Approvals policy written. Can I slip it into the feature PR I already have open? And how will I know the file is correct?**

Give it a pull request of its own instead, from a branch in the repository, adding the policy at `.claude/approvals.yml` in the repository's root. That's the first step in turning on Claude Approvals in observe mode, where the GitHub check shows what the policy would decide and normally counts as passing.

Claude tells you whether the file is correct. Merge when Claude comments that it "found the policy file in this change valid". An invalid file produces a failed check titled **This change breaks a policy file**, and you fix the file in that same pull request. After the merge puts the file on the default branch, Claude Approvals can start billing.